**The "No Frames Received" checklist for Zoom raw video**

The Zoom plugin's troubleshooting checklist for missing raw video frames in the Zoom Windows Meeting SDK goes beyond call order and timing. It asks the developer to confirm five more things:

- The user ID is valid, meaning not 0 and present in the participant list.
- That user has video turned on.
- The subscription uses `RAW_DATA_TYPE_VIDEO`.
- The renderer delegate, the object that receives frames, implements `onRawDataFrameReceived()` correctly.
- The SDK user has the required permissions, as host or co-host or through granted permission.